**A file got deleted mid-conversation. What JSON goes back?**

*Hey all! A teammate removed `notes.txt` while my agent was running, and then Claude sent a `view` command for it through the text editor tool. I know I have to answer somehow, but what's the exact message shape on the Messages API?*

Reply with a `user` message that holds a single `tool_result` block marked as an error:

```json
{
  "role": "user",
  "content": [
    {
      "type": "tool_result",
      "tool_use_id": "toolu_01A09q90qw90lq917835lq9",
      "content": "Error: File not found",
      "is_error": true
    }
  ]
}
```

Put the `id` of Claude's `tool_use` block in `tool_use_id`, the error text in `content`, and set `is_error` to `true`. "Error: File not found" is an example message suited to any attempt by `str_replace_based_edit_tool` to view or modify a file that doesn't exist, so it fits your deleted file whether Claude asked to read it or to change it.